**Streaming Claude with retries in a loop: which event has the token, and can later attempts give me another?**

*Agent on `claude-opus-5-5`, streaming everything, fallback credit beta on.*

Read the final `message_delta` event. Both `fallback_credit_token` and `fallback_has_prefill_claim`, the `stop_details` fields for fallback credit, arrive there in a stream, so your handler has to consume the stream to its last `message_delta` before it decides how to retry.

Run the same check on every attempt. When the retry on the fallback model is refused too, that refusal can return a new token. It isn't promised, since each refusal has to meet the conditions for a token, so handle `null` on any pass through the loop.